Some Claude Team and Enterprise organizations limit the desktop extensions their users can reach, so ToolUniverse, the library of 600+ scientific tools, has to be added by an Organization Owner. On the "Desktop" tab of Admin settings > Connectors, the Owner clicks "Browse", searches for "ToolUniverse", selects it and clicks "Add to your team". Each member still has to download the Claude Desktop App and install ToolUniverse from Settings > Extensions. The restriction comes from the Desktop Extension Allowlist, and the Owner confirms that its "Allowlist" toggle is on before browsing.